# The Description-Discernment Loop in the AI Fluency Framework

The AI Fluency Framework, taught in Claude Academy's course "AI Fluency: Framework Foundations," organizes skilled work with AI into four competencies: Delegation, Description, Discernment and Diligence. The first three are concerned primarily with effectiveness and efficiency. Diligence comes last and covers the ethical and safety aspects of working with AI, with the purpose of keeping a collaboration responsible, transparent and accountable.

One lesson of the course joins two of these competencies in a single working practice. Description is the skill of telling Claude clearly what is needed, and Discernment is the skill of judging what comes back. In the lesson on the Description-Discernment loop, learners use both skills with Claude on a real project that they planned earlier in the course. The stated aim is to produce, through human-AI collaboration, results beyond what the person or the AI could reach alone.

Each task in the project passes through four steps:

1. **Describe.** State clearly what you need from Claude.
2. **Discern.** Judge the quality of what you receive.
3. **Refine.** Respond on the basis of that judgment.
4. **Integrate.** Bring in your own expertise and judgment.

The cycle applies task by task. A project made of an outline, a draft and a summary runs the loop for the outline, again for the draft and again for the summary, continuing until the whole project is complete.

The course turns to Diligence in the lesson that follows the one on the loop.